Suppose an agent session in the Claude Managed Agents beta should be held to $1.25 USD of list cost, and the code should confirm the cap afterward. In Python, the dollar figure is sent as the cents string `"125"` in the `budget` argument of `client.beta.sessions.create`. Reading `session.budget.max_list_cost.amount` on the returned session gives back `125`, meaning 125 cents.

```python
session = client.beta.sessions.create(
    agent=agent.id,
    environment_id=environment.id,
    budget={"type": "limit", "max_list_cost": {"amount": "125", "currency": "USD"}},
)
print(session.budget.max_list_cost.amount)  # 125
```